**We have more than 1,000 members, and the Claude for Government Analytics API keeps giving me the same first batch. How do I get the rest?**

A request without `page` always returns the first page. While the response's `has_more` is `true`, send the same request again with `page` set to the value of `next_page`. This query reads October's usage, 1,000 members at a time:

```text
?group_by[]=actor&limit=1000&starting_at=2026-10-01T00:00:00Z&ending_at=2026-11-01T00:00:00Z
```

For the next 1,000, add `&page=` and the `next_page` value, and repeat until `has_more` is `false`. Send the other parameters as they were; `limit` is the one you can change between pages. If you get a 400 error with the code `cursor_param_mismatch`, start again from the first page, without `page`.